**Q: I only want to tweak a card's styling in one of the commerce-agents demo apps. I figure I still need the API running and an Anthropic key to see it rendered?**

You need neither. Every web app in the examples of Anthropic's anthropics/commerce-agents repository serves a `/showcase` page, which renders each of that app's components from fixture data in `lib/showcase-fixtures.ts`. The page works without the API and without an API key.

If you do launch a full demo with `python scripts/run_demo.py <vertical>`, the script prints the storefront's showcase URL when the demo is up. The examples README advises opening the showcase page when changing a component, which fits your styling task.